**New to this: can I tell the Claude API exactly when to shrink a long conversation into a summary? And will Claude also answer my question in that same request?**

Yes to the first, no to the second. Replacing earlier messages with a summary is called compaction, and the `compact-2026-09-04` beta puts its timing in your hands. You send a request that includes the `compaction` param, and the response is a single `compaction` block. That block then replaces the messages it summarizes.

A compaction request returns only that block and never a reply, so don't expect an answer to come back with it. If you use the beta tool runner in the Anthropic TypeScript SDK, `runner.compactBeforeNextTurn()` makes the request and swaps the history for you, provided you pass `betas: ['compact-2026-09-04']`.